**New to this. What am I supposed to see if the clinical-trial-protocol skill can't join the pieces of my protocol together?**

Joining happens in Step 5 of the skill, which lives in the anthropics/healthcare repository. If concatenation fails, the Step 5 instructions tell Claude to show an error, ask you to check that the three section files exist and are readable, and include the error details. The message template is:

```
Error: Unable to concatenate protocol sections.

Please check that all section files exist and are readable:
  - waypoints/02_protocol_foundation.md
  - waypoints/03_protocol_intervention.md
  - waypoints/04_protocol_operations.md

Error details: [error message]
```

Those three files are the outputs of Steps 2, 3 and 4, and `[error message]` is a placeholder for the specific error that occurred.